**Can I tell whether a logged Claude Code response came from the main chat, from compaction, or from one of our subagents? I'd also like to know the model.**

Yes, both are attributes of the `claude_code.assistant_response` OpenTelemetry event. The `model` attribute is the model identifier, for example "claude-sonnet-5". The `query_source` attribute names the subsystem that issued the request.

Example `query_source` values are `"repl_main_thread"`, `"compact"`, and `"agent:custom"`, the last of which marks a user-defined subagent. These are examples and not an exhaustive list, so let your queries tolerate other values. Grouping the events by `model` and `query_source` shows which model answered for which part of Claude Code.